When an application needs to show the top activities at a destination, or to recommend tour and activity products narrowed by traveler type, interests or price, the data can come from the Amadeus Travel Builder APIs. Writing the code that makes those calls is the job of one component in Amadeus's Claude plugin, Amadeus Travel Builder. That component is called `activity-search`.